Phone numbers, articles and scrapers each have a pair of tools in one Claude marketplace plugin. Phone numbers have `list_phone_numbers` and `search_available_phone_numbers`; articles have `list_articles` and `get_article`; scrapers have `list_scrapers` and `get_scraper`. The same plugin also lists `whoami` and `get_brand`. It is Lorikeet, from the platform whose AI agents work across voice, chat and email.